**Q: I want to pull a big backlog of old records into Claude. My hunch is that the Small Business plugin's build-connector skill would consider Zapier wrong for that. Am I right?**

You are. The discovery file in Anthropic's build-connector skill calls Zapier a poor fit for pulling large volumes of historical data, or anywhere a per-task cost would add up, because Zapier bills per task. It calls Zapier a good fit when the need is a lookup or an action on demand, when volume is low, or when the alternative is a fragile custom build. Before committing to Zapier, Claude is told to check `zapier.com/pricing.md` for plan tiers and how tasks are billed, and to put the estimate in front of the owner, following `use-zapier.md`, "Estimating the task bill".